**Fresh install: will the server take our corporate login tokens out of the box?**

*We've just stood up self-hosted Claude Managed Agents, and I expected it to accept tokens from our company identity provider right away.*

It won't until you configure single sign-on. A self-hosted Claude Managed Agents server starts out accepting exactly one credential, a shared key called the server API key. After you set up single sign-on, a second option opens up: each person or service can call the server with a token issued by your OpenID Connect (OIDC) identity provider. Both methods then work side by side.

For anyone who hasn't reached the install stage, access to self-hosted Claude Managed Agents is requested through your Anthropic account team.